**Q: I've run plenty of signup experiments where the winning variant brought in junk addresses. Does the testing in Email List Growth - Automations.app look at anything beyond raw signups?**

According to the plugin's Claude marketplace listing, it does. The `email-signup-testing-and-attribution` skill measures email list growth and runs signup A/B tests, which compare two versions of a signup, using five factors: confirmed opt-ins, attribution, subscriber quality, cost and downstream outcomes. Attribution means crediting a signup to the source that produced it, and downstream outcomes are results that follow the signup. Confirmed opt-ins and subscriber quality are the two factors most relevant to your concern about junk addresses.